# Code review: rebuilding history for the Claude beta Messages API

This Python helper prepares stored content blocks, held as dictionaries, before they are resent in `messages` to POST `/v1/messages`.

```python
def rebuild(block):
    return {"type": block["type"], "content": str(block.get("content") or "")}
```

**Comment 1: failed compactions are corrupted.** A `compaction` block summarizes previous context in `content`. When compaction failed, `content` is null (`None` in Python) and the server handles the block as a no-op. The `or ""` converts that into an empty string, which the API does not allow.

**Comment 2: opaque fields disappear.** Compaction blocks should be round-tripped from responses to later requests so that context survives compaction boundaries. Their optional `encrypted_content` (opaque metadata from the prior compaction) and `signature` are to be returned verbatim. This helper drops both.

**Comment 3: MCP results are flattened.** The `content` of an `mcp_tool_result` block may be a string, but it may equally be an array of text and image blocks. An image block from an earlier response has `type: "image"`, a base64 `source` with media type and data, and optional `transformations` applied by the server before the model observes the image. Calling `str()` destroys that structure, and the required `tool_use_id` is lost as well.

**Comment 4: uploads lose their file.** A `container_upload` block represents a file to be uploaded to the container, where it becomes available in the input directory. Its fields are `type`, a required `file_id` and optional `cache_control`. The helper removes `file_id` and adds a `content` field that is not among them.

**Suggested change:** keep each block as it was stored.

```python
import copy

def rebuild(block):
    return copy.deepcopy(block)
```